# Quick reference: keys, commands and settings added in Claude Code 2.1.0

Version 2.1.0 of Claude Code, Anthropic's coding tool for the terminal, added or changed the following controls.

**Keys**

- Shift+Enter began to work out of the box in iTerm2, WezTerm, Ghostty and Kitty, with no edits to terminal configs.
- Ctrl+B was unified for bash commands and agents, so one press backgrounds all running foreground tasks at the same time.

**Vim motions**

| Keys | Action |
|---|---|
| `;` and `,` | Repeat an f/F/t/T motion |
| `y`, `yy`, `Y` | Yank |
| `p`, `P` | Paste |
| `iw`, `aw`, `i(`, `a(` and others | Text objects |
| `>>`, `<<` | Indent and dedent |
| `J` | Join lines |

**Slash commands**

- `/plan` enables plan mode directly from the prompt.
- `/teleport` and `/remote-env` let claude.ai subscribers resume and configure remote sessions.

**Settings**

- `language` configures the language of Claude's responses, as in `language: "japanese"`.
- `respectGitignore`, placed in `settings.json`, gives per-project control over the behavior of the @-mention file picker.

**Environment variables**

- `IS_DEMO` hides the email and organization from the UI, which is useful for streaming or recording sessions.
- `CLAUDE_CODE_FILE_READ_MAX_OUTPUT_TOKENS` overrides the default token limit for file reads.